**Seeing webhook trouble without a monitoring service**

Mei runs a small shop and has an agent that handles order events pushed from an MCP server. She is about to build a separate health checker to learn whether the webhooks are arriving.

With the MCP Events extension (SEP-3415, 2026-10-05), her client already refreshes the webhook subscription by calling `events/subscribe`. When that call refreshes an existing subscription, the response MAY include a `deliveryStatus` object, which lets the client detect delivery problems with no separate monitoring channel. A failing subscription can return this fragment:

```json
"deliveryStatus": {
  "active": false,
  "lastDeliveryAt": "2026-02-19T15:45:00Z",
  "lastError": "http_4xx",
  "failedSince": "2026-02-19T15:50:00Z"
}
```

Mei can log these fields at each refresh. The object is optional and servers may omit it entirely, so her code has to work when it is absent.